`WinMain`, the standard entry point of a Windows GUI application, already comes with a message loop in its usual form. The Zoom plugin's Windows Video SDK guide notes that this loop must actually be running for Zoom Video SDK callbacks to fire, since the SDK delivers them as Windows messages. The standard loop is:

```cpp
MSG msg;
while (GetMessage(&msg, NULL, 0, 0)) {
    TranslateMessage(&msg);
    DispatchMessage(&msg);
}
```